An existing study plan is meant to be added to rather than replaced when Anthropic's claude-for-legal Law Student plugin plans a student's bar or exam prep. If `~/.claude/plugins/config/claude-for-legal/law-student/study-plan.yaml` is present, it is loaded and extended. Details about the student come from `CLAUDE.md` in that same folder: target study hours per day, prep course, weak subjects for MBE and essay work, the jurisdiction, format and date of the bar exam, and current classes when the plan is not for the bar. Loading both files is the opening work of the `study-plan` skill.